On an investing newsletter's reader Q&A bot, the quote function gets called for questions about dividends and foreign listings, neither of which it can answer. Its explanation reads only "stock info." In the Claude Messages API, an extremely detailed `description` in the tool definition is the most important factor in tool performance. The text should cover what the tool does, when it should and shouldn't be used, what each parameter means and how it affects behavior, and any important caveats or limitations.

```json
{
  "name": "get_stock_price",
  "description": "Retrieves the current stock price for a given ticker symbol. The ticker symbol must be a valid symbol for a publicly traded company on a major US stock exchange like NYSE or NASDAQ. The tool will return the latest trade price in USD. It should be used when the user asks about the current or most recent price of a specific stock. It will not provide any other information about the stock or company.",
  "input_schema": {
    "type": "object",
    "properties": {
      "ticker": {
        "type": "string",
        "description": "The stock ticker symbol, e.g. AAPL for Apple Inc."
      }
    },
    "required": ["ticker"]
  }
}
```

This version limits tickers to major US exchanges, states that the output is the latest trade price in USD, and rules out other company information.